Government bulletins and fact-checking reports come from outside a news organization, yet one Claude news connector includes them alongside its publisher's in-house material. According to its marketplace listing, this public third-party information sits next to the news releases, yearbook entries and photos in the proprietary database of Taiwan's CNA (中央社). The connector in question is 中央社新聞 CNA TAIWAN NEWS.